MagicSchool is committed to "human-in-the-loop" AI assistance, according to Anthropic's customer case study. In practice, its Claude-powered K-12 platform handles administrative tasks, which frees educators to focus on meaningful interactions with students. Founder Adeel Khan states the division of roles this way: "AI will never replace a teacher. It's the teacher's expertise that makes a difference, and AI is the assistant."